**Sequence: the first steps of the privacy-legal cold-start interview**

The `cold-start-interview` skill configures the privacy-legal plugin in Anthropic's claude-for-legal repository. Its early steps run in this order.

**Step 1: the opening.** Claude is scripted to name the work ahead, which is data processing agreements (DPAs), data subject access requests, privacy impact assessments, and watching for "when the regs move under you." It then asks for ten minutes to find out what kind of privacy shop it is serving.

**Step 2: Part 0 begins.** Under the title "Who's using this, and what's connected," three quick questions precede the privacy specifics. The skill states that these "shape how the plugin works, not what it can do."

**Step 3: the role question.** The answer carries into every skill's work-product header and framing. A lawyer's outputs are headed "ATTORNEY WORK PRODUCT." A non-lawyer's outputs are framed as research, with attorney-review checkpoints placed before legally consequential steps.

**Step 4: the practice-setting question.** The user selects solo/small firm (no hierarchy), midsize/large firm, in-house, government/legal aid/clinic, or none of these. The selection drives the escalation matrix shared by all skills and alters some DPA-authority questions.

**Step 4a: the branch for a poor fit.** Some practices fall outside the categories, among them international arbitration, public international law, amicus-only work, academic consulting, pro bono panel, tribal court, military justice and maritime. Claude is told to invite a description in the user's own words, build the profile from it, and flag each template field as filled, adapted, or left empty because it doesn't apply. The skill holds that a forced fit yields a worse profile than a sparse but true one.

**Step 5: recording.** The setting is written as `**Practice setting:**` in the practice profile's `## Who we are` section.